A freight routing company writes its backend in Go and wants a small dispatcher that picks up each agent job and launches a separate container for it. The agents are Claude Managed Agents sessions in a self-hosted environment, meaning tool execution happens on the company's machines while Anthropic runs the agent loop.

The Go SDK provides a work poller for this. `environments.NewWorkPoller` takes a context, a client and an `environments.WorkPollerOptions` struct, whose fields are `EnvironmentID`, `EnvironmentKey`, `BlockMs`, `ReclaimOlderThanMs`, `Drain` and `AutoStop`.

```go
poller := environments.NewWorkPoller(ctx, client, environments.WorkPollerOptions{
    EnvironmentID:      environmentID,
    EnvironmentKey:     environmentKey,
    BlockMs:            param.Null[int64](),
    ReclaimOlderThanMs: param.NewOpt[int64](2000),
    Drain:              true,
    AutoStop:           param.NewOpt(false),
})
```

Iteration uses three methods: `poller.Next()` advances, `poller.Current()` returns the current work item, and `poller.Err()` reports an error. `AutoStop: param.NewOpt(false)` suits this dispatcher when the launched container makes the stop call for its own item.